**`file`: the source type tied to the Files API**

`file` connects two parts of Claude Platform. The Files API is where an image gets uploaded, and the Messages API is where Claude reads it. In an image content block, the nested `source` object describes where the picture comes from, and setting its `type` to `file` makes the block reference an image uploaded through the Files API. The two other values, `base64` and `url`, cover inline encoded data and web addresses instead.